**When a `wag` credential triggers a token request**

A credential of type `wag` (workload authorization grant, beta in Claude Managed Agents) holds no token or secret that you manage. Anthropic obtains the access token on the agent's behalf, and it asks for the first one when a call to the MCP server first needs it. Two events lead to a replacement token: the current token getting close to expiry, and the MCP server responding with a 401.